**Do tokens cost more inside a Claude Managed Agents session than they do on the Messages API?**

They cost the same per token. A Claude Managed Agents session bills every token it consumes at the standard rate listed for the model the agent runs on. With Claude Opus 5.6, for example, that means $4 USD per million base input tokens and $20 USD per million output tokens. Prompt caching multipliers, which set the price of cache writes and cache reads relative to base input, work identically in a session.

The extra item on the bill is session runtime, which is charged on top of tokens. On Amazon Bedrock, AWS bills the sessions and these rates don't apply.